**I'd like to bring our own encryption key to Enterprise Frontier Safeguards. What has to be in place before I start?**

Three things, for Enterprise Frontier Safeguards (EFS, in beta) on Claude Models on Google Cloud (Anthropic managed). You need the `roles/claude.admin` role on the Google Cloud project whose organization is going to use EFS. That organization must have been given access to EFS, and obtaining access can alter settings in ways you can't reverse. Finally, because you want your own key, customer-managed keys have to be turned on for the organization.

The third item applies only to teams using their own key. A workspace without one falls back to an Anthropic-managed key.